The platform lead at a game studio is deciding how many teammates should hold the secret that updates which networks may call Claude. It looks like a minor housekeeping credential to him.

It carries much more power than that. With Claude Platform's beta Admin API for the IP allowlist (header `admin-ip-allowlist-2026-10-22`), a write replaces the entire list. Whoever holds a credential that can write may broaden the list until every IPv4 address is admitted. They may also shrink it so that every covered system except their own is shut out, and in a Claude Console organization that includes production API traffic.

Claude Enterprise organizations have a further point to track. An Enterprise Admin API key with the `write:ip_allowlist` scope does not stop working when the person who created it leaves or moves to another role. The lead should restrict who holds such a key and delete it once unused.